`organization_role` is an optional String argument of the `anthropic_service_account` resource in the Anthropic Terraform provider (public beta). It sets the org-level role of the service account, a named non-human identity. The available values are "admin" and "developer", and the default is `developer`. Removing the argument from the configuration keeps the current value.

```terraform
resource "anthropic_service_account" "example_service_account" {
  name              = "ci-deploy-bot"
  organization_role = "admin"
}
```